# Questions about strict tool use: streaming and schema handling on the Claude API

Strict tool use is one of the two structured outputs features, alongside JSON outputs. Setting `strict: true` on a tool guarantees schema validation on tool names and inputs.

**Will the tool's arguments show up gradually in a stream?**
They may. A strict tool input can come one parameter at a time, or the entire input can come at once when the call ends. Write the handler so that either order of events works.

**The stream has gone quiet. Is the connection dead?**
A pause alone doesn't show that. The API emits `ping` events during long pauses in a structured outputs stream, and those events can be spaced 30 seconds apart. Configure idle timeouts to exceed 30 seconds. Piece sizes might also change, so they shouldn't be relied on.

**Is a strict tool's schema stored?**
It is cached temporarily. Strict tool use runs on the same grammar pipeline as JSON outputs (`output_config.format`), and that pipeline caches the JSON schema for optimization, for up to 24 hours since its last use. The cache holds only the schema. Prompts and outputs are processed with zero data retention (ZDR), for which the feature has qualified eligibility.

**What does the cache mean for protected health information (PHI)?**
Structured outputs are HIPAA eligible, but JSON schema definitions must contain no PHI. That excludes it from property names, from `enum` and `const` values, and from `pattern` regular expressions. Schemas become grammars that are cached separately from message content and lack the same PHI protections. PHI should appear only in prompts and responses, where HIPAA safeguards protect it.